**Bronto connector: raw search only, or aggregations too?**

Both. Through the Bronto connector from the Claude marketplace, Claude can search raw telemetry events over any time range, and it can also aggregate them. The supported aggregations are counts, sums, averages and percentiles, along with grouping and time bucketing, which splits results into intervals so that a trend becomes visible. Before either kind of query, Claude can discover which datasets exist in Bronto and inspect their schemas to learn what fields they hold. You could ask for the individual events from one afternoon, and then ask for the same data as a count grouped by a field and bucketed over time.